Writing a schema check for a restaurant ordering bot, Lucía needs the exact shape of an ordinary tool call in the Claude Messages API, including which parts may be absent. That shape is the generic `ToolUseBlock`. It has `type: "tool_use"`, an `id` string, an `input` map of arbitrary values, and a `name` of at least one character. Its `caller`, which identifies the party that invoked the call, defaults to `{"type":"direct"}`.

```json
{
  "type": "tool_use",
  "id": "call_1",
  "caller": {"type": "direct"},
  "input": {"dish": "paella"},
  "name": "add_to_order"
}
```

The remaining field, `toolset_name`, is optional and may be null. For a toolset member's tool_use it gives the toolset family, and it must be 1 to 64 characters matching `^[a-zA-Z0-9_-]+$`. Lucía's check accepts blocks without it and rejects an empty `name`.